**Attaching receipts and managing transactions through Claude**

Adding a receipt to a transaction has a dedicated tool, `expense___user_attachReceiptToTransaction`, in the Navan plugin listed in the Claude marketplace, and it is the only tool shown there with the `expense___user_` prefix. Managers have a separate set of three. Searching corresponds to `expense___manager_searchTransactions`, viewing details to `expense___manager_getTransactionDetails`, and making changes to `expense___manager_updateTransaction`. Navan's listing presents these within a plugin for accessing and analyzing Navan financial and travel data.